**Which agents can start a workflow run unprompted?**

On a self-hosted Claude Managed Agents server, certain agents can decide by themselves to start a workflow run, meaning the background execution of an agent-written script that launches many agents. To identify them, look at two things in each agent's definition. The first is the multiagent type, and the second is whether the definition turns workflows off. Any agent that has the type `multiagent_20261001` and doesn't turn them off has dynamic workflows, a beta feature.